The owner of a small machine shop has half a minute between calls and wants yesterday summed up in a handful of numbers he can repeat without misleading anyone.

The morning page from the `daily-production-report` skill in Claude for Manufacturing has a part for this, the headline figures, placed third, after the safety blocks and the freshness banner. It shows:

- good output against plan
- total output beside good output, when the two differ
- OEE with its three components: availability, performance and quality
- downtime minutes
- scrap at standard cost, which is an estimate

Each caveat sits on its own figure, so he reads a qualification next to the number it applies to. If no standard cost is available, the skill reports scrap in units and says that it could not be priced.